With the Trainual plugin for Claude, users can search their company's processes, policies, and role responsibilities. They can also see who has completed their training. Both abilities operate within what the user's Trainual permissions allow, because access through the plugin follows those permissions. The plugin is listed on the Claude marketplace and connects Trainual to Claude.